Before a call with the general counsel or outside counsel, a litigator using Anthropic's Litigation Counsel Plugin can get a deep, read-ready briefing on a single matter by running `/litigation-legal:matter-briefing [slug]`. When the question concerns the whole portfolio instead, such as how risk is distributed, which deadlines are coming up and which matters have gone stale, the rollup comes from `/litigation-legal:portfolio-status`.